# Questions about the authorities behind the claim-chart templates

**What are the templates?** They are baseline lists of elements for common civil causes of action and affirmative defenses. They belong to the claim-chart skill of the litigation-legal plugin in Anthropic's claude-for-legal GitHub repository.

**Which authority supports the trespass template?** Trespass to land draws on Restatement (Second) of Torts § 158. The listed elements are the plaintiff's possession of the land, intentional entry by the defendant (which includes causing a thing to enter), and a lack of consent or privilege.

**Can one template rest on two bodies of law?** Accord and satisfaction does. It follows UCC § 3-311 for negotiable instruments and common law in other cases. Its four elements run in sequence: a bona fide dispute exists over an unliquidated or disputed claim, the parties agree to settle it, performance is tendered in full satisfaction, and the tender is accepted.

**Does a cited Restatement or code section make the list binding?** It does not. The library describes its templates as a baseline rather than an authority. Whenever a template and the controlling pattern jury instruction or statute differ, the instruction or statute governs.

**What happens when a claim or defense has no template?** The library does not claim to be complete. The elements are mapped from the controlling pattern instruction, statute or Restatement. A template that is likely to recur across matters is then added along with its citation. A jurisdiction caveat completes the entry by stating where the elements vary and offering one representative alternative formulation.